### Claude Code managed settings and related errors in the Anthropic PHP SDK

Claude Code managed settings were added to the Admin API in version 1.11.0 of the Anthropic PHP SDK, released on 2026-11-19. That version also added the `sandbox_egress_restricted` error to the Admin API's plugin methods. One day later, on 2026-11-20, version 1.12.0 followed with a single feature, the `image_dimensions_too_large` error code. A PHP project needs 1.12.0 or later to have all three additions.